Hard-coded in a mobile journaling app's backend is a throttle written long ago, with one ceiling per model family and a comment naming the company's usage tier. A new hire cannot match that tier name to anything current and wonders whether someone must apply for an upgrade.

The numbers predate a change from June 26, 2026, when Anthropic raised rate limits across the Claude API. Claude Sonnet and Claude Haiku limits were matched to Claude Opus at every usage tier, and the tiers, the levels that determine an organization's limits, were consolidated into three: Start, Build, and Scale.

No action was required. Most organizations moved to a higher tier, and none received lower limits than before, so the old throttle may be holding traffic back. The new hire can view the current tier and limits in the Claude Console at platform.claude.com/settings/limits and update the ceilings from there.